**`set_max_thinking_tokens` control request**

`set_max_thinking_tokens` is the control request that carries a session's thinking budget in its `max_thinking_tokens` field, in the Claude Agent SDK for TypeScript. Version 0.3.283 changed how a missing value is read: omitting `max_thinking_tokens` leaves the budget unchanged. Resetting the budget to the session default requires sending `null`.

```ts
max_thinking_tokens: null
```